Wedding photographers use a studio-management app whose Claude agent can send final invoices, erase raw files and reschedule shoots. The developer has to decide which actions should stop and wait. All three are custom tools in Claude Managed Agents, run by the app itself, and each takes its own `permission_policy`.

The recommended value is `always_ask` in three cases, and this app happens to have one of each. A person must approve the call: the owner signs off on every invoice. The effects cannot be undone: erased files stay erased. End-user text relayed to the agent should not be enough by itself to run the tool: a client's forwarded message should not move a shoot.

The setting goes beside `input_schema` as `"permission_policy": { "type": "always_ask" }`. For a call whose `evaluated_permission` is `ask`, the app sends a `user.tool_confirmation` and runs the tool only after approving.